"Transcription (Linux)" is an example in the Video SDK skill of the Zoom plugin, a partner-built Claude plugin in Anthropic's knowledge-work-plugins repository. Its pattern is to capture raw audio per user where supported and pass it to automatic speech recognition (ASR). The example states when the pattern fits: "Use this pattern when you need a simple speech-to-text pipeline on top of captured session audio."